A podcast-production service runs its editing jobs as Claude Managed Agents sessions, and the producer wants them shown twenty to a screen. The developer tried sending a counter (screen 1, screen 2, screen 3) to the API, the way the service's own database works.

Most Managed Agents list endpoints use cursors instead, in the `page` / `next_page` scheme. The `limit` query parameter caps the number of items on a page. The `page` query parameter takes an opaque cursor, a value copied from the `next_page` or `prev_page` field of an earlier response. The first request carries no cursor:

```
GET /v1/sessions?limit=20
GET /v1/sessions?limit=20&page=<next_page from the first response>
```

Both requests need an API key, an `anthropic-version` header and the beta header `anthropic-beta: managed-agents-2026-04-01`. A few Claude API endpoints, such as Message Batches and Models, paginate with a different scheme.